A consultant who designs AI workflows for advisory firms asks why a meeting-prep process would hand each lookup to a helper instead of having the main assistant call every system itself. The `/pre-meeting` skill in Anthropic's Claude for Financial Advisors plugin, which dispatches one `source-extract` subagent per data source, gives two reasons.

The first concerns context. Raw payloads such as email threads, full holdings tables and an estate look-back stay out of the main Claude's context, so the prep document is assembled from one compact block per source instead of one raw dump per source. The second concerns timing. The extraction work for every source happens at once, rather than one after another within the main Claude's own reasoning.